A two-person travel startup has customers who use Claude and customers who use ChatGPT. Devon, the only engineer, worries that showing an interactive itinerary inside chat will mean two codebases and a rewrite of his existing server.

Anthropic's `build-mcp-app` skill, part of the `mcp-server-dev` plugin, describes a design that avoids both costs. It defines an MCP app as a standard MCP server that also serves UI resources, meaning interactive components rendered inline in the chat surface. In the skill's words: "Build once, runs in Claude *and* ChatGPT and any other host that implements the apps surface."

The skill calls the UI layer additive. Underneath, the server still consists of tools and resources and speaks the same wire protocol. Devon keeps that base and adds widgets on top of it. For anyone who has never built a plain MCP server, the `build-mcp-server` skill covers the base layer.